Crop-monitoring software sends an agent large field images and lengthy sensor readouts through the Claude API. Once a field is assessed, the developer's code goes back and swaps those bulky tool results for one-line extracts.

This is client-side pruning, and it rewrites earlier turns. On models that run the preserved-thinking check (named on Anthropic's Preserved thinking page), the rewrite invalidates every thinking block that comes after it, and Anthropic's migration guidance lists the pattern as having no workaround.

On those models the size decision moves earlier. Downscale each image and trim each readout before the first request that carries it; 1280×720 is a safe default for images. When room is needed later, use the server-side edits: context editing to clear old tool uses or thinking, or compaction to summarize and continue. The check compares the conversation as sent, so neither counts as an edit.